A request leaving an agency's proxy for Claude for Government should carry exactly one tenant allowlist, and it should be the agency's own. Getting there takes two actions on each request to the Claude for Government domains. The appliance first strips whatever allowlist header the client sent, then writes one header holding the agency's allowed tenant IDs. The header being removed and then set is `Anthropic-Allowed-Tenant-Ids`, the basis of tenant restrictions.